The `/ip-legal:takedown` skill in the ip-legal plugin of Anthropic's claude-for-legal repository does not handle non-US regimes, because the DMCA is US-specific. For the EU DSA, the UK OSA, the India IT Rules and other regimes, the skill tells Claude to "flag and route," meaning that the matter is flagged and sent elsewhere instead of being handled within the skill.